**I shared my Claude plugin with a teammate, and she says it's grayed out. Also, can I take it back later?**

Grayed out is the normal starting state. A shared plugin appears in the Shared with you section of each recipient's Plugins tab and stays grayed out until that person enables it. Group members see it the same way when you share with a group, which is Enterprise only.

When you share with specific people on a Team or Enterprise plan, the plugin shows your name as the owner, and sharing creates a link that opens it for anyone it's shared with. Recipients get your current version of the plugin, and you can stop sharing at any time.